A piano teacher hands an iPad to young students during lessons and relies on its Guided Access feature. Lately it refuses to switch on, and once it would not turn off. The Tinyphone plugin in the Claude marketplace, mainly a way to keep only chosen apps on a kid's or a parent's iPhone, includes a skill on this subject named `tinyphone-guided-access`. Its listing says the skill covers Guided Access on iPhone and iPad when it fails. On why it will not start, the listing names three topics: being outside an app, the Accessibility Shortcut, and the iOS 26 "Guided Access Unavailable" reports. The skill also covers Guided Access that will not end. Both of the teacher's problems, the failed start and the stuck session, fall within it.